Grace is moving her team's onboarding checklist into a panel inside Zoom. Its "Read the handbook" button relies on opening a new window, and she wants to know whether that will still work there.

The Zoom Apps architecture reference in the partner-built Zoom plugin, found in Anthropic's knowledge-work-plugins repository, lists the limits of the embedded browser in which a Zoom App runs. Support for `window.open` is limited, and apps should call `zoomSdk.openUrl()` from the `@zoom/appssdk` SDK instead. Grace should switch her handbook button to that method.

Two other limits affect her design. The embedded browser supports no browser extensions, so the checklist can't depend on one. It also gives no access to browser-level storage across different apps, so her checklist can't use browser storage to share data with another app.